**Q: I'm picky about how work product looks, and this memo is going to co-counsel. Am I stuck with Claude's standard look for a legal memo?**

You can direct the visual styling in the prompt. When asking Claude for a legal memo on discovery documents, describe the appearance you want and say that it should replace the default styling. You can also name the audience by asking for formatting suitable for sharing with co-counsel. For example:

```
Generate a professional legal memo with clear sections, proper
citations to source documents, and formatting suitable for sharing
with co-counsel. Opt for elevated, elegant typography, tight spacing,
and muted color instead of using your default styling.
```

Claude delivers the memo as a .docx document organized into sections.